Reviewing simplified worksheets from his department, a social studies chair senses that several have become too easy in the wrong way, and he wants names for the problems. Rule R4 in the social studies reference of Anthropic's `k12-lesson-differentiation` skill lists five below-level failure modes. Single-cause simplification reduces complex historical causation to one factor, which undermines the disciplinary thinking the standard requires. Answer-embedded questions reveal the historical interpretation in the question itself. Fill-in-the-blank narratives have students only insert pre-given facts. Presentism framing simplifies historical context by using modern values without scaffolding that context. Multiple-choice sourcing is a failure when the standard requires open analysis or argument. These are avoided because R4's goal is to preserve productive struggle, with scaffolds that support thinking without revealing answers.